**Apart from new events, what did Claude Code hooks gain in the 1.0.5x and 1.0.6x releases? I'm curious about env vars, JSON output and whether hooks can be switched off.**

Four releases are relevant. Claude Code 1.0.58 added the `CLAUDE_PROJECT_DIR` environment variable for hook commands. Version 1.0.59 made two changes: it exposed PermissionDecision to hooks, including the value "ask", and it gave the `UserPromptSubmit` hook support for `additionalContext` in advanced JSON output. In 1.0.64, hook JSON output gained a `systemMessage` field for displaying warnings and context. As for switching hooks off, 1.0.68 added a setting named `disableAllHooks`.